A developer who sends the same long text to the Claude API over and over may want quicker replies and a lower cost. Both improvements come from one idea, which is to keep the processing Claude has already done on that text rather than throwing it away after each request, then reuse it the next time the text is sent. The Claude API feature that does this is called prompt caching. Content that is never repeated gains nothing from it.